A translation agency keeps a one-line checklist for security scares involving Claude's private connection to its glossary server: open the admin page and delete whatever looks old. That shortcut is risky, because revoking a certificate authority (CA) makes requests fail immediately on any install that still uses it.

Claude Enterprise MCP tunnels have an ordered procedure for this job, called "Check each tunnel":

1. List the CAs in use by printing each install's CA fingerprint.
2. Add any other CA that a proxy might still serve.
3. Allow for a CA whose fingerprint you have no record of.
4. Have the Owner (an Owner or Primary Owner) compare the list with **Certificates** on the tunnel's page and check each token.

The first three steps settle what belongs on the tunnel, so the comparison comes last. The agency runs this check when a step of the compromise response calls for it.